Having HIPAA readiness enabled excludes a Claude Enterprise (claude.ai) organization from one group of Admin API endpoints that other Enterprise organizations have: Claude Academy enrollments. Being a Claude Console (Claude Platform) organization excludes you from more. Besides Academy enrollments, Console has no Admin API access to spend limits, plugins, project tags or Claude Tag, the last two of which are beta features for Enterprise.